**Why recent chat project numbers are missing or shift**

A report on Claude chat project activity can fail when it asks for a very recent day, and numbers pulled earlier can differ by a few percent when pulled again days later. Both effects are expected: data usually arrives about 1 day late, the delay depends on the query, and later revisions happen. The too-recent-date error states the latest available day, so a client can retry with it. This is how the Claude API's beta Get Chat Project Usage endpoint, `GET /v1/organizations/analytics/apps/chat/projects`, behaves for Claude Enterprise organizations calling it with a `read:analytics` key.